**Running unrelated steps side by side**

Adding a vendor to a tracker spreadsheet does not have to wait for that vendor's contract, and the contract does not have to wait for the tracker. When two pieces of a Cowork task are independent like this, they can run in parallel instead of one after the other. To get that, ask Claude to spin up subagents for them.